Full credit card numbers (known as PANs) and full bank account numbers aren't given to Claude when it pays for approved purchases through Shopify's wallet. What is visible is narrower: your shipping addresses, plus each saved payment method's nickname, expiration date, card type, and last four digits of the card or bank account. That is the access Claude Duet has after you connect Shop Pay, in the research preview for US users on Pro and Max plans.